**Q: Exactly-once execution: does the Python reference custom tool loop for Claude Managed Agents guarantee it?**

It doesn't. The reference loop is the async client pattern that can reconnect or restart by reading call state from the session's events. If the process dies while a custom tool is in the middle of running, that tool is executed again after the restart.

So the tools behind your `call_tool(name, input)` function must be safe to repeat. Picture a tool that appends a row to an inventory table: a crash after the write, but before the `user.custom_tool_result` event is sent, leads to a second run and a duplicate row. Design it so that a second run with the same input leaves the same end state, for example by setting a value instead of adding to it.